**Who the Fingerprint MCP Server is for**

The Fingerprint MCP Server, a connector between Claude and Fingerprint's device intelligence platform, is aimed at three groups: fraud analysts, developers and security teams. Fingerprint's listing in the Claude marketplace says that the connector enables these users to investigate suspicious activity and to understand traffic patterns more quickly. The speed benefit is Fingerprint's own claim about its product.